An agent that migrates a company's old wiki page by page accumulates hours of tool results, and its history cannot keep growing. The team wants it smaller without giving up prompt cache reads on every step.

The Claude API has two server-side ways to do this. Context editing clears older content and restarts the cache only at the moments it clears. Server-side compaction summarizes history and restarts the cache only at the moments it summarizes. Trimming in the client's own code on each turn would restart the cache on each turn.

With context editing, each clear restarts the cache at that point, so the team clears enough at once to make the restart worthwhile. They also check recall on their eval, to see whether the agent still remembers the earlier pages it needs.